**FAQ: which setter controls what on a Claude request in Rust?**

These answers cover `MessageCreateParams` in the `anthropic` crate, the Rust SDK for the Claude API. The SDK is in beta, and its interface can change between minor releases.

**Which call switches on extended thinking?**
The `thinking` setter. For adaptive thinking with summarized output, write `params.thinking(ThinkingConfigAdaptive::new().display(ThinkingDisplayMode::Summarized))`. Both types come from `anthropic::types::messages`. Models differ in the thinking settings they accept, so check the target model first.

**Is effort part of that thinking config?**
No. Effort belongs to the output config and has its own setter: `params.output_config(OutputConfig::new().effort(EffortLevel::High))`. `OutputConfig` and `EffortLevel` are also in `anthropic::types::messages`, and the accepted effort settings vary by model too.

**Can I use prompt caching without picking a block?**
Yes. Call `params.cache_control(CacheControl::ephemeral())` on the request itself, and the prompt is cached up to the last cacheable block.

**How do I get a one-hour cache lifetime?**
Change the value, not the setter. Where you would pass `CacheControl::ephemeral()`, pass `CacheControlEphemeral::new().ttl(CacheControlEphemeralTtl::OneHour)`, which sets the time to live (TTL) to 1 hour.

**I set a beta field. Is the beta now enabled?**
Not yet. The setter fills in the field but does not add the beta header. Name the beta yourself with `add_beta()`, as in `.add_beta("server-side-fallback-2026-07-01")`.

The stable settings chain together on one request:

```rust
use anthropic::types::messages::{
    CacheControl, EffortLevel, OutputConfig, ThinkingConfigAdaptive, ThinkingDisplayMode,
};

let params = params
    .thinking(ThinkingConfigAdaptive::new().display(ThinkingDisplayMode::Summarized))
    .output_config(OutputConfig::new().effort(EffortLevel::High))
    .cache_control(CacheControl::ephemeral());
let message = client.messages().create(params).await?;
```